**I tried to open the Claude Science desktop app and I can't get in anymore. Did I lose all my projects?**

Your saved work isn't deleted. The standalone Claude Science desktop app has closed, and Claude Science is now part of Claude. Access to the standalone app ended on December 16, 2026, and Enterprise customers had until January 8, 2027. The catch is that your saved Claude Science work doesn't move into Claude automatically, so waiting won't make it appear. Add it to Claude yourself by going to claude.ai/move-claude-science.